**Zoom says "Bucket not found" for my BYOS storage. That means my IAM policy is too tight, doesn't it?**

No, that error points somewhere else. In the BYOS guide of the partner-built Zoom plugin in Anthropic's knowledge-work-plugins repository, "Bucket not found" is caused by a wrong region or a wrong bucket name. Missing S3 permissions are listed as the cause of a different issue, "Permission denied." For Zoom Video SDK BYOS (Bring Your Own Storage), which writes cloud recordings directly to your Amazon S3 bucket, the fix for "Bucket not found" is to verify that the bucket name and the region match exactly.